# The `/export` command in Cowork

`/export` saves a transcript of a Cowork task that stayed on your computer, meaning an earlier task that ran locally and that you continue in Claude Desktop. Type it inside the task itself:

```
/export
```

Timing matters on Enterprise plans. If an admin turns off Cowork for your role or organization, these tasks open read-only, so run the command before that happens.